**Making edited system prompt text take effect in a continued Claude Code conversation**

Suppose you are refining `--append-system-prompt` wording and returning to the same Claude Code conversation with `--continue` after each edit. By default, where recording applies, the system prompt recorded at the first request is reused until the conversation is compacted, so new wording waits. To have the prompt rebuilt on each request, run with `--system-prompt-snapshot off`.

```bash
claude --system-prompt-snapshot off
```

The reuse behavior corresponds to the flag's default value, `on`. You need v2.1.257 or later of Claude Code to use the flag.